# Decision Guide: Fixed, Recommended and Free Choices in the Claude LTI Key

The Claude LTI is an LTI 1.3 integration that brings Claude for Education together with Canvas LMS by Instructure. Claude for Education administrators and Learning Management System (LMS) administrators are the people expected to set it up. When they build its developer key in Canvas, the non-URL settings fall into three groups.

**Enter as specified**

- *Key Name:* type "Claude LTI."
- *Title:* type "Claude LTI" again. The two fields carry the same text.
- *Privacy Level:* find it under Additional Settings and toggle it to Public.

**Follow the recommendation**

- *Placements:* Canvas fills this area with defaults. Anthropic recommends clearing them out and adding two options, "Course Navigation" and "Assignment Edit." This is given as a recommendation, unlike the name fields and the Privacy Level, which are stated as plain steps.

**Write your own**

- *Description:* no exact wording is prescribed. Enter a short description of the LTI 1.3 app.

A quick way to decide while filling in the form:

| Question | Answer |
|---|---|
| What do I call the key? | Claude LTI, in both Key Name and Title |
| Which Privacy Level do I pick? | Public |
| Do I keep the default placements? | The recommendation is to remove them |
| Which placements do I add? | Course Navigation and Assignment Edit |
| What goes in Description? | A brief description of the app, in your own words |